**Q: We split our big agent into several smaller ones that share one set of credentials. So the risk is compartmentalized now?**

A: Not yet. Anthropic's "Zero Trust for AI Agents" guide says that if you give multiple agents the same credentials, "you have failed to compartmentalize the risk." Each agent should have its own access credentials.

Every agent instance also needs a unique, cryptographically rooted identifier that persists across its actions. The guide explains that this lets you filter audit logs by agent, reconstruct action sequences and attribute outcomes to specific instances. Without a distinct identity, correlating logs during an incident becomes guesswork, since you can't determine which agent accessed a resource, triggered an error or made a specific decision.